**Can I talk to Claude out loud in the desktop app instead of typing? And can I approve its changes by voice?**

You can talk, but approvals stay on screen. In the Code tab of Claude Desktop, look in the prompt box for the **Talk to Claude** button, whose icon is five vertical bars with the tallest in the middle. If it's there, clicking it starts a voice call: Claude replies aloud and relays what you ask for to the session, meaning the coding conversation you have open.

Permission prompts and plan approvals aren't handled by speaking, so answer those on screen when they appear. Click **End call** to hang up. Voice calls are in public beta on Pro, Max, Ultra, and Team plans.